**Can I pick the model that approves actions in auto mode?**

Yes, on Claude Code v2.1.302 or later. Set the `CLAUDE_CODE_AUTO_MODE_MODEL` environment variable to a full model ID, such as `claude-sonnet-4-6`, and the auto mode classifier runs on that model in place of the default, which is usually Claude Sonnet 5. If you connect through a cloud provider, that provider's own full model IDs are accepted as well.

Several cases override your choice. Server-side review or an Anthropic-configured classifier model can check actions instead. Claude Opus 5 or later and Sonnet 5.5 or later aren't accepted, and a model that a model policy excludes isn't used. A model your provider can't serve makes the checks fail, so checked actions are denied.